Workflow runs and async tools create an exception to the pattern in which a Claude Managed Agents (beta) session goes idle to wait for input. With workflow runs open, or in a session with async tools, a tool call can wait for your answer while the status stays `running`. Answer each such call when its event arrives.